A tenth-anniversary slideshow at a web-design agency is supposed to show Claude adoption from the very first login. The developer pages backward through the Compliance API Activity Feed, the log of who did what and when, and the results run dry well short of that day.

No bug is involved. The feed's history starts, at the earliest, when the Compliance API was first enabled for the organization. Recording is not retroactive, and earlier activity is not backfilled, so the chart has to begin at enablement.

One category can break that boundary. In an organization enrolled in Access Transparency, Access Transparency events are recorded even while the Compliance API is off, so a few entries may be dated before enablement. The oldest event in such a feed doesn't mark where general recording began.